# Exercise: move file content through the Claude API with Java streams

**Goal.** Using the Anthropic Java SDK, write a program that uploads a PDF from a URL, writes an existing file with the ID `file_abc123` to an `OutputStream`, and prints the `retry-after` header if the API answers with an error. Assume that `client` is an `AnthropicClient` and `path` is a destination path.

**Solution.**

```java
try {
    FileUploadParams params = FileUploadParams.builder()
        .file(
            MultipartField.<InputStream>builder()
                .value(URI.create("https://example.com/path/to/file").toURL().openStream())
                .filename("document.pdf")
                .contentType("application/pdf")
                .build()
        )
        .build();
    FileMetadata fileMetadata = client.files().upload(params);

    try (HttpResponse response = client.files().download("file_abc123")) {
        response.body().transferTo(Files.newOutputStream(Paths.get(path)));
    }
} catch (AnthropicServiceException e) {
    System.out.println(e.headers().values("retry-after"));
} catch (Exception e) {
    throw new RuntimeException(e);
}
```

**Step 1: the upload.** `MultipartField` is the SDK class that carries a file. Its `value(...)` method takes an `InputStream`, here the stream of a URL, and the builder also receives a filename and a content type. Bytes held in memory fit the same slot: `new ByteArrayInputStream("content".getBytes())`, with `"document.txt"` and `"text/plain"`.

**Step 2: the transfer.** `response.body().transferTo(...)` sends the binary content to any `OutputStream`. This solution happens to use a file stream. The response is opened in try-with-resources.

**Step 3: the failures.** Whenever a request fails, whether from a connection failure or from an error response, the SDK throws a subclass of `AnthropicException`. The compiler won't demand a handler for it, because these exceptions are unchecked. The ones raised for an error response all extend `AnthropicServiceException`, whose `headers()` method exposes the response's headers. `values("retry-after")` gives back a list of that header's values.